A wedding caterer's ordering system, written in Go, keeps each event's guest list as a CSV on disk, and the owner wants an agent to total the meal choices. Claude Managed Agents handles this by mounting the file into a session, one run of an existing agent in an environment. With the Anthropic Go SDK the job has two steps. First `client.Beta.Files.Upload` stores the file and returns an object carrying an `ID`. Then that ID goes into `Resources` when `client.Beta.Sessions.New` creates the session.

```go
file, err := client.Beta.Files.Upload(ctx, anthropic.BetaFileUploadParams{File: guestList})
if err != nil {
    panic(err)
}

session, err := client.Beta.Sessions.New(ctx, anthropic.BetaSessionNewParams{
    Agent:         anthropic.BetaSessionNewParamsAgentUnion{OfString: anthropic.String(agent.ID)},
    EnvironmentID: environment.ID,
    Resources: []anthropic.BetaSessionNewParamsResourceUnion{{
        OfFile: &anthropic.BetaManagedAgentsFileResourceParams{
            FileID:    file.ID,
            MountPath: anthropic.String("/guests.csv"),
        },
    }},
})
if err != nil {
    panic(err)
}
```

Here `guestList` is an open file handle, and the agent and environment were created earlier.